**Q: New to this codebase. Before I write a test for the Browser Use Demo in Anthropic's claude-quickstarts repo, what ready-made setup can I reuse?**

The shared setup is in `conftest.py`, which provides pytest fixtures, the reusable mocks and data that tests draw on. The test README lists eight key fixtures:

- `mock_streamlit` is the complete Streamlit mocking setup.
- `mock_browser_tool` is a BrowserTool mock.
- `sample_tool_result` offers various ToolResult configurations.
- `sample_messages` holds diverse message structures for testing.
- `edge_case_messages` holds messages designed to trigger edge cases.
- `mock_asyncio_loop` is a controlled event loop for testing.
- `mock_environment` sets up environment variables.
- `clean_environment` removes environment variables.